For users to sign in to AWS from inside Claude Desktop on 3P (third-party inference) and use Amazon Bedrock, the **Bedrock credentials** card needs the AWS region plus four SSO values. These are a start URL (like `https://d-xxxxxxxxxx.awsapps.com/start`), an SSO region (like `us-east-1`), an account ID (like `123456789012`) and a role name (like `BedrockInference`). A Bedrock base URL and a Bedrock service tier may be added or left out. This approach is called in-app AWS sign-in, and its **Credential kind** is **Interactive sign-in**.